**I've got my discovery report from Brand Voice. What's the actual difference between generating guidelines now and resolving questions first?**

They differ in order. In the discover-brand skill of Tribe AI's Brand Voice plugin for Claude Cowork, "Generate guidelines now" chains straight to this slash command, with the discovery report as its input:

```
/brand-voice:generate-guidelines
```

"Resolve open questions first" puts a step in between: you work through the high-priority questions before any guidelines are generated. Open questions are the ambiguities that the discovery agent could not settle on its own, such as two brand documents that conflict. Both options appear among the next steps Claude is told to offer after presenting the report.